"Which knobs am I allowed to turn?" asks the new owner of the S3 bucket behind a karaoke song-request bot. After applying the Terraform file for Enterprise Frontier Safeguards (EFS) on Claude Platform, the setting open to free choice is `review_expiry_days`, the lifetime of review files. It takes 1 to 9999 and defaults to 2555, about 7 years. Add it to the apply command:

```bash
-var "review_expiry_days=<days>"
```

Apart from that, the bucket configuration, bucket policy, key policy, roles and role policies must stay unedited.

Choose a number at least 8 days longer than the time to respond to a case, which Anthropic can tell you. Every object whose name starts with `review-` expires, finished review or not. A new number also applies to files already stored, so lowering it can expire older files and remove earlier versions.